The beta for asking Claude from inside an artifact, part of Claude's Artifacts feature, lets a user request a change from within the artifact itself. Anthropic's changelog entry of November 30, 2026 gives the benefit in these words: "small tweaks no longer mean switching back to the chat." A user who has the beta and wants a minor adjustment to an eligible artifact they can edit makes the request there instead of returning to the conversation.